A backend developer is paged because the company's Mac app can no longer get users into embedded Zoom meetings. The logs show a 401 and a message about the signature, and he needs to know where to look.

The fast decision tree in the Zoom plugin's Meeting SDK macOS runbook, part of a partner-built Claude plugin in `anthropics/knowledge-work-plugins`, maps this symptom directly: "401/signature errors -> backend signature claims/time skew/app credentials mismatch."

The runbook lists a backend-generated Meeting SDK signature/JWT among the required credentials, so the backend is where he starts. He inspects the claims that the backend puts in the signature, checks for time skew (clocks that disagree), and confirms that the Meeting SDK app credentials, the Client ID and Secret, are the matching ones.